**`coworkEgressAllowedHosts` and the other earlier key names**

`coworkEgressAllowedHosts` is the earlier name of `allowedEgressHosts`, one of six managed-configuration keys in Claude Desktop on 3P (third-party deployments) that have an older `cowork...` name. Versions of Claude Desktop before 19.28495.0 need these earlier names. Later versions accept the earlier name and the newer name alike. No end date applies to the earlier names, and they are the names that appear in the app's diagnostic report.